**Q: I'm new to MCP and keep seeing "pay as you go" in the stateless proposal. Is that about billing? And why split one handshake into several pieces?**

It refers to protocol complexity and state. In SEP-2575, "Make MCP Stateless" (a Model Context Protocol proposal created 2025-06-18, status Final), "pay as you go" means simple, stateless features come by default, and the overhead of stateful, long-lived connections appears only where that functionality is required. Splitting the initialization handshake follows from this principle. The authors wanted a more modular, flexible and understandable protocol in which each component has one well-defined responsibility, such as `server/discover` for discovery. Clients can then use only the parts of the protocol they need.